After a bad release, a hotel concierge bot's team tries to rebuild the timeline: which conversations started, which stored login changed, and who edited the notification endpoint. One search of AWS CloudTrail shows only part of the story.

Claude Platform on AWS splits Claude Managed Agents routes between CloudTrail's two event types:

```text
Data         /v1/sessions
Data         /v1/environments   (including /work routes)
Data         /v1/memory_stores
Management   /v1/vaults         (including /credentials routes)
Management   /v1/webhooks
```

Conversations are sessions, so their calls appear as Data events, alongside environment, environment work and memory store calls. The stored login is a vault credential and the notification endpoint is a webhook, so both of those changes are Management events. The HTTP method does not decide the type: `GET /v1/vaults` is Management and `DELETE /v1/sessions/{id}` is Data. The full timeline needs both event types.